A clinical monitoring plan (CMP) is a document separate from the trial protocol. According to the NIH/FDA clinical trial protocol template in the clinical-trial-protocol skill from Anthropic's healthcare repository, it should describe in detail who will conduct the monitoring, at what frequency, at what level of detail, and how monitoring reports are distributed. Using one is optional, but if no separate CMP exists, the template directs the writer to put all of those details into Section 10.1.7, Clinical Monitoring, of the protocol itself.